A bootcamp instructor has worked through the first three parts of an incident-response exercise, and her agent team can find root causes. Its findings still live only in chat, and she wants a report that students can save.

Part 4 of Anthropic's "Ship Your First Managed Agent" workshop, in the anthropics/cwc-workshops repository, adds file output in about 10 minutes. She pastes one prompt into Claude Code:

```
let it write a postmortem PDF
```

Claude Code attaches a second skill, `postmortem-report`, next to the runbook skill from Part 1. A skill is a folder of instructions the agent loads on demand. Claude Code also implements the download. In the dashboard's SRE Agent panel she then asks:

> Write the postmortem PDF.

A download button appears under the chat.